**Update a Telemetry Destination: where it can be called**

Update a Telemetry Destination is a beta Claude API operation, `POST /v1/organizations/telemetry_destinations/{destination_id}`, that changes the settings, state or workspace coverage of an OpenTelemetry destination. It can be called in three places. The direct Claude API serves it at `api.anthropic.com` with a Bearer API key. Claude Platform on AWS serves it at `aws-external-anthropic.$AWS_REGION.api.aws` with AWS SigV4 signing. Google Cloud (Anthropic managed) serves it under `claude.googleapis.com` with a Google access token. Each platform therefore has its own base URL and its own authentication method.